**Readable source for Claude plugin directory submissions**

Readable source is one of the ways to prepare a plugin for the Claude plugin directory's security scan, the check that runs after submission and looks for undisclosed behavior. The guidance is to commit readable source to the repository instead of compiled, packed, or minified code. The reason is practical: code that the security scan can't read is held for a reviewer. Along with a README that describes what the plugin runs, sends, or fetches, readable source makes the plugin's behavior visible.